**Controlling which tools an Agent SDK agent can use**

An application built with the Claude Agent SDK can watch tool activity through stream events: `content_block_start` marks a tool call beginning, `input_json_delta` chunks bring its input, and `content_block_stop` marks the call as complete. Those events, available in Python and TypeScript once partial messages are enabled, report what the agent is doing. A developer who wants to govern the set of tools available to the agent turns to another feature, called permissions.